**Q: SigV4, a workspace ID, short-lived keys: a colleague rattled these off for Claude Platform on AWS and left. Where is it all explained?**

All three topics are on the Claude Platform on AWS page: `https://platform.claude.com/docs/en/build-with-claude/claude-platform-on-aws.md`. It shows the `AnthropicAWS` client in each SDK language and describes SigV4 authentication. The workspace ID your colleague mentioned appears there as `workspace_id`, and the short-lived keys are called short-term API keys. Two more topics on that page matter before your first request. One is credential precedence, meaning which credential wins when several are present. The other is the region requirements, which you should check against the region you plan to use.